Watching her internal dashboard, a team lead cannot tell how far along Claude is or what it is doing at this moment, since every row shows a static title. The developer, who uses the TypeScript Claude Agent SDK, can render a summary from the Task tool calls. It counts completed and in-progress tasks. For an `in_progress` task it shows the `activeForm` label in place of the `subject` title, and it falls back to `subject` when no `activeForm` exists. Here `tasks` is the application's map of tasks by ID:

```typescript
const items = [...tasks.values()];
const completed = items.filter((t) => t.status === "completed").length;
const inProgress = items.filter((t) => t.status === "in_progress").length;
console.log(`Progress: ${completed}/${tasks.size} completed`);
console.log(`Currently working on: ${inProgress} task(s)`);

for (const [id, task] of tasks) {
  const text = task.status === "in_progress" && task.activeForm ? task.activeForm : task.subject;
  console.log(`${id}. ${text}`);
}
```

The session needs the Task tools. Setting `CLAUDE_CODE_ENABLE_TODO_TOOLS=1` in `env` opts in models that lack them by default.